Staff at an agricultural-equipment dealer have been copying useful Claude conversations and coding-session transcripts into a shared folder by hand. A developer is asked to fetch them programmatically from the company's Claude Enterprise organization.

Claude's Compliance API can return this content to a Compliance Access Key that carries the `read:compliance_user_data` scope. The scope grants reads of user chats, messages, files, projects, session metadata and transcripts (sessions in apps such as Cowork and Claude Code), and user preferences, along with organization users and group members.

The reach is wider than the handful of conversations the developer has in mind. Such a key can read every chat, file, project and session transcript in every organization it covers, including content the primary owner has not seen. It should be kept in a secrets manager like a production database credential, never in source control or SIEM forwarder configuration.